**Q: File creation and code execution in Claude Enterprise: under the BAA or not?**

Covered, with an exclusion. File creation and code execution in Claude Enterprise is an Eligible Service under versions of Anthropic's Business Associate Agreement (BAA) accepted after 12/2/25. The coverage excludes network access and the use of external websites, so those parts fall outside the BAA even though the feature itself is within it. As with other Claude Enterprise features, coverage starts only after the organization's Primary Owner activates HIPAA compliance in the organization settings under "Data and privacy" and accepts the BAA.